**I've been assuming that the React Aria plugin for Claude draws on the docs at react-aria.adobe.com. Is that right, or does it rely on some other material?**

Your assumption is right. According to its listing in the Claude marketplace on claude.com, the React Aria plugin uses the React Aria documentation content available at https://react-aria.adobe.com. That address is the only origin of content that the listing names. The plugin provides tools for browsing the React Aria documentation, so the content at https://react-aria.adobe.com is the material that those tools work with.